"Stop using your bucket" is the part of Anthropic's documentation to read before ending Anthropic's access to an Enterprise Frontier Safeguards (EFS) customer-held S3 bucket. The step that follows is deleting the CloudFormation stack. Four things outlast the deletion: the bucket, the bucket policy, the lifecycle rules and the KMS key. Retained data is not removed either and stays until the customer deletes it.